**Running a Claude Code skill apart from the conversation**

To have a skill's work done in isolation, Claude Code can hand it to a fresh subagent. The body of `SKILL.md` becomes that subagent's prompt, and the `agent` field picks its type. Nothing discussed earlier in the session is visible to it, which means the skill must be written to make sense by itself. The frontmatter line that turns this on is `context: fork`:

```yaml
context: fork
agent: Explore
```